**Why is `label_name` sometimes missing?**

*I'd love a human-readable name next to each Purview label GUID. Some Compliance API responses include `label_name`, but my Activity Feed data never does, and plenty of files lack it everywhere. What's the pattern?*

`label_name` is an optional field on entries in `purview_sensitivity_labels.labels`, and it holds the name of the Microsoft Purview sensitivity label as stored inside the file. Whether you see it depends on where you look and on the file:

- File metadata and chat messages can include it. The Activity Feed never returns it.
- Uploads from before December 9, 2026, don't have it.
- Some later uploads lack it too, because the file stores no name.

Every entry does have `label_id`, the label's GUID. Labels are a beta feature for Claude Enterprise organizations.